**Q: I installed the Zoom plugin from Anthropic's knowledge-work-plugins repo. Does it have a list of Zoom Docs endpoints somewhere, and where does that list come from?**

Yes. The plugin lives under `partner-built/zoom-plugin` in the knowledge-work-plugins GitHub repository, and its rest-api skill carries a reference file at `skills/rest-api/references/zoom-docs.md`. That file is an endpoint inventory for the Zoom Docs API, and it describes itself as authoritative for this product area. Its content mirrors the official Zoom API Hub OpenAPI document, which it names as the canonical source: https://developers.zoom.us/api-hub/zoom-docs/methods/endpoints.json. For authentication details, `zoom-docs.md` points to a sibling file called `authentication.md`.